One of three supplier emails has come back marked differently from the others, and the materials planner covering for the buyer wants to know why it isn't ready.

In the Claude for Manufacturing plugin, the `supplier-quote-request` skill holds a supplier email draft when any of four conditions is true for it:

- no contact address is on file for that supplier
- the released package has no response due date
- the drawing revision is not verified
- the supplier is not confirmed approved for the process and the buyer has made no requalification decision

A held draft is still emitted in the reply the same way, and it goes through the same outbound check for leaked names and prices. Only its header changes:

```
=== SUPPLIER EMAIL — HELD — <supplier> ===
```

Chase and restatement drafts are handled likewise, with `SUPPLIER CHASE — HELD` as the chase label.